A running coach comes back from a race expo with a long sheet of sign-ups. Entering each runner by hand and labeling them one at a time would eat his evening.

His newsletter runs on Kit, an email marketing service for creators. The Kit MCP, Kit's listing in the Claude marketplace, links Claude directly to his Kit account and includes eight bulk tools:

```
bulk_add_subscribers_to_forms
bulk_create_custom_fields
bulk_create_subscribers
bulk_create_tags
bulk_delete_tags
bulk_remove_tags_from_subscribers
bulk_tag_subscribers
bulk_update_subscriber_custom_field_values
```

For the expo list, `bulk_create_subscribers` adds the runners and `bulk_tag_subscribers` tags them. If he later reorganizes, `bulk_remove_tags_from_subscribers` takes tags off subscribers and `bulk_delete_tags` deletes tags in bulk, while `bulk_update_subscriber_custom_field_values` changes custom field values across many subscribers.